Outbound network access was never configured for a coffee importer's supplier-research agents. The Kubernetes install of release 0.14.0 used its default, and the importer wants the same behavior after upgrading.

In self-hosted Claude Managed Agents releases after 0.14.0, the choice is no longer implicit: `helm upgrade` requires `egress.mode` in every sandbox values file. To keep the default of 0.14.0 and earlier, each file needs three settings together:

- `egress.mode`, set to `publicInternet`
- `egress.clusterCIDRs`
- `egress.cmaServer`

The Kubernetes deployment instructions show the same combination. The importer has two sandbox values files, and both get all three settings before the upgrade. A deployment on `egress.mode: gateway` has a different requirement, which is naming the server's Services in the sandbox values file.